`data_refreshed_at` is a value returned by both `GET /v1/organizations/analytics/cost` and `GET /v1/organizations/analytics/usage` in Anthropic's Usage and Cost Analytics API. When Claude API rates are derived by dividing cost amounts by token counts, it caps the date range. Compare the two endpoints' values, take the earlier one, and set `ending_at` at or before it. A second rule applies alongside that cap: `starting_at` and `ending_at` should both fall on UTC midnights, and the two reads should share the same range.